An investment analyst has seen many corporate alliances announced before any real work began. Reading about Bain and Anthropic, she asks whether projects were underway and where the firms intended to go next.

At the time of the August 25, 2026 announcement, Bain & Company and Anthropic were already working together on client engagements across multiple industries. The forward-looking part was an expectation: as the partnership develops, the two firms expected to expand their collaboration wherever the highest-value opportunities exist. The engagements they said they would pursue together span AI strategy, technology modernization, and AI-enabled operations, with Bain as a Global Premier partner, the top tier of the Claude Partner Network.